**Decision guide: load testing from the MCP Inspector CLI or from mcpdo**

Both clients drive the same load engine. The CLI (`--method tools/call --load`) connects, runs and disconnects, while `mcpdo tools/call --load` uses a connection that the mcpdo daemon already holds.

**Choose the CLI when one process cannot generate enough load.** A Node process has a ceiling, and only the CLI offers `--load-workers <n>`, over HTTP or SSE. It connects once so that sign-in happens up front, then launches `n` copies of its own command, which use stored credentials only. They share `--load-concurrency`, `--load-requests` and `--load-rate` evenly, and each receives the remaining settings, such as duration, warm-up, scenario and argument rows, unchanged.

**Choose the CLI when you need `--output`.** That flag and `--load-workers` are the two load flags that mcpdo does not take.

**Choose mcpdo when the connection is already set up.** The run uses the daemon's live client, including transport, headers and OAuth tokens. It takes a single round trip, so neither a long `--load-duration` nor many stages get cut off, although the connection's request timeout applies to every call.

Three details matter when moving a test to mcpdo:

- Paths given to `--load-scenario`, `--load-args-file` and `--load-baseline` are relative to your working directory, because `mcpdo` reads the files and passes the parsed contents to the daemon.
- `--format json` yields the summary object without the CLI's `{ "result": … }` envelope and without progress lines. The default `--format text` shows the same table as the CLI, with progress on stderr.
- Elicitations, the server's requests for an answer from the client, are cancelled because nothing can be answered mid-run. Use `connect --elicit off` so that the server does not ask.